A QA engineer runs test suites that print huge logs. She wants long Claude Code conversations to last despite all that output, and she wonders whether she still needs an old setting she once added to make shell commands run faster.

Claude Code 2.1.51 changed two defaults that apply to her. Tool results larger than 50K characters are persisted to disk, where the threshold had been 100K. This reduces context window usage and improves conversation longevity.

The second change concerns BashTool, which runs shell commands. From 2.1.51 it skips the login shell (the `-l` flag) by default when a shell snapshot is available, which improves command execution performance. Getting that behavior previously required this setting:

```bash
CLAUDE_BASH_NO_LOGIN=true
```

When a shell snapshot is available, she gets the skip without setting the variable.